**Choosing the annotation for a repeatable MCP tool**

An MCP server author who wants Claude Code to treat a tool as safe to call twice first checks whether the tool modifies anything. A tool that leaves everything unchanged gets `readOnlyHint`. One that may modify something, yet is harmless to run a second time with identical arguments, gets `idempotentHint`. The chosen key goes under `annotations` in the tool's `tools/list` entry with the value `true`, and one of the two is enough. A status-setting tool uses the second kind:

```json
{
  "name": "set_issue_status",
  "annotations": {
    "idempotentHint": true
  }
}
```